**The `env` block of a federated EKS container**

`env` in an EKS Pod spec carries the settings for Claude API Workload Identity Federation with a projected token. `ANTHROPIC_IDENTITY_TOKEN_FILE` gives the token file's path, and the other entries give IDs:

```yaml
env:
  - name: ANTHROPIC_IDENTITY_TOKEN_FILE
    value: /var/run/secrets/anthropic.com/token
  - name: ANTHROPIC_FEDERATION_RULE_ID
    value: fdrl_...
  - name: ANTHROPIC_ORGANIZATION_ID
    value: 00000000-0000-0000-0000-000000000000
  - name: ANTHROPIC_SERVICE_ACCOUNT_ID
    value: svac_...
  - name: ANTHROPIC_WORKSPACE_ID
    value: wrkspc_...
```

`ANTHROPIC_WORKSPACE_ID` is required when the federation rule covers multiple workspaces.